# Reply to a product owner: "Will users notice the tunnel change?"

You asked whether Thursday's config edit to our Claude Enterprise MCP tunnel will be visible to members. We run it on one Docker Compose host, so with the standard procedure there is a short gap, and this is where it comes from.

Updating a live tunnel stack means deploying an edit while interrupting as few calls as we can. On Compose the edit is to files in `config/`. (Kubernetes installs deploy edited values instead: `values.yaml` for Helm and `kubectl apply`, the Application's values for Argo CD.) We then run this from the deployment directory:

```bash
docker compose stop tunnel-client &&
  docker compose up -d --force-recreate mcp-proxy tunnel-client &&
  sleep 5 && docker compose logs mcp-proxy
```

**Calls already in progress** get a grace period. A tunnel client that is shutting down gives them up to 60 seconds to end. This is why we stop `tunnel-client` first and recreate it together with `mcp-proxy`: bouncing the proxy by itself can cut those calls off.

**New requests** are the gap. The host takes none from the moment the client begins stopping until the open calls have ended and the new client has connected. A no-gap procedure avoids this by starting a second Compose project before the first is stopped. It has conditions of its own, and if we don't meet them we deploy with the gap.

I also checked two prerequisites. Our tunnel's page in claude.ai has a **Connect tokens** section and shows no **Beta** badge or **Beta token**, so it isn't a research preview tunnel, whose upgrade guidance would come first. And this isn't a new release, which would have to start with the upgrade procedure that verifies and prepares it.